**`default` permission mode for `claude -p` and Agent SDK sessions**

`default` became the starting permission mode for some `claude -p` and Agent SDK sessions in Claude Code 2.1.302 (October 16, 2026). The change covered sessions with no permission mode set that ran on third-party providers, with telemetry off, or on a fresh install. Passing the mode explicitly keeps auto mode:

```bash
claude -p --permission-mode auto
```